# Planning memo: rates and prerequisites for adopting Claude Fable 5.2

To: platform lead. Subject: replacing Claude Opus 5.

**Prerequisite.** Claude Fable 5.2 requires 30-day data retention. Claude Opus 5 is available under a legacy zero data retention (Legacy ZDR) arrangement, but Claude Fable 5.2 isn't unless Anthropic expressly authorizes it. On the Claude API, a request from an organization or workspace that lacks 30-day retention fails with a 400 `invalid_request_error`.

**Rates in USD per million tokens**

| | Claude Opus 5 | Claude Fable 5.2 |
|---|---|---|
| Input | $5 | $8 |
| Output | $25 | $40 |
| Prompt cache read | $0.50 | $0.20 |
| Fast mode input | $10 | $16 |
| Fast mode output | $50 | $80 |

**Reading the table.** At equal token counts, each million input tokens adds $3 and each million output tokens adds $15, while each million cache read tokens saves $0.30. It takes 10 million cache read tokens to offset the increase on one million input tokens, and 50 million to offset it on one million output tokens. For both models, the fast mode input and output rates are twice the standard ones. Claude Mythos 5.2 has the same fast mode price as Claude Fable 5.2 on the Claude API.

**Cloud options for fast mode.** Claude Fable 5.2 accepts `speed: "fast"` on Claude Models on Google Cloud in both the Anthropic managed and Google managed forms. Google Cloud sets prices for the Google managed form, so get those figures separately. Claude in Microsoft Foundry supports fast mode for deployments hosted on Anthropic. There, requests go to a `claude-fable-5-2-fast` deployment and carry no `speed` field.